Hiroshi's spreadsheet-cleanup agent for a produce wholesaler opens an empty directory on the company's server. The price sheet isn't there, and neither is the GitHub project holding the cleanup scripts. Both used to appear automatically when Anthropic hosted the container.

They appeared because of `file` and `github_repository` session resources, which Claude Managed Agents (beta) offers in a cloud environment. There, Anthropic manages the mounting of files and repositories.

The company's server is a self-hosted sandbox: a worker program that Hiroshi runs carries out the agent's bash and file tool calls. Those two resource types are among the features given up with that choice. Hiroshi has to stage the price sheet himself and mount the GitHub repository himself, so that both are present where the worker runs the agent's commands. The agent definition can stay unchanged, since it is the same for either environment.